**Q: For our launch risk review: what can actually go wrong when a live conversation changes Claude models?**

List it as lost reasoning, not as failed calls. As of 2026-09-03, a mid-conversation model switch on the Claude API doesn't fail a request that replays `thinking` blocks. What varies with the direction of the switch is whether those earlier blocks are used.

On an upgrade from Claude Opus 5 or Claude Fable 5 to Claude Fable 5.1, the blocks are kept and fed to the model. On the reverse move, the older model cannot read Claude Fable 5.1's blocks, so the API leaves them out of that call and doesn't bill the dropped tokens. Your `messages` array isn't edited, so Claude Fable 5.1 reads every block again on return, provided the client keeps the history intact.